Imagine a schedule in self-hosted Claude Managed Agents that relies on a vault, and someone archives that vault. Sessions stop starting, because the server reacts when something that the schedule uses is archived or missing. An environment in that condition has the same effect, and so does a blocked MCP server host. Ask the person who created the scheduled deployment to correct the error and unpause it, since the state that the server applied is paused.